**Q: How far back can I go in anthropic-sdk-python versions and still supply my own HTTP client? Same question for a top-level error class.**

Both features trace to the same release. Version 0.3.14 of the Anthropic Python SDK, dated 2023-10-11, added support for passing in an httpx client, meaning a client object from the httpx HTTP library that you create yourself and hand to the SDK's client. That release also exported a root error type from the package, which is the top-level error class you are asking about. So 0.3.14 is the earliest version with these two additions, and 0.3.13 (2023-09-11) and older releases came before them.